**Deciding on a paused call by hand**

Writing code to send `user.tool_confirmation` events is one way to answer a tool call that waits for approval in Claude Managed Agents, a beta product. The alternative is interactive: you see the pending call in your terminal, choose to allow or deny it, and the confirmation event is sent for you. The CLI command for this is `ant beta:sessions connect`.